# Questions about mixing user content with late results in the Claude Messages API

Async tools let a Messages API request answer a tool call more than once. The first `tool_result` has `status: "running"`, and any result sent afterward for the same call is a *late result*. These questions cover what can share a turn with a late result. They concern the Messages API only, since Claude Managed Agents sessions have their own set of async tool errors.

**Can a late result travel in the same message as something the user typed?**

Yes. One `user` message can hold a late result together with text or an image. The condition is order: every `tool_result` block goes at the front, and the text or image goes behind them.

**What does `` `tool_result` blocks must come before other content `` tell me?**

It reports that something other than a result, for instance a text block or an image, was placed ahead of a late result. That content may be inside the result's own `user` message or in the `user` message directly above it.

**Why would a different message matter?**

Back-to-back `user` messages are merged by the API. For the ordering check, two of them in a row behave like a single message whose content runs from the first into the second.

**So giving the text its own earlier message won't help?**

Correct. After the merge, the text is still in front of the late result, and the request fails with the same error.

**Did Claude see the rejected request?**

No. The error is a 400 `invalid_request_error`, and the API sends it back without calling Claude.

**Does this apply to batches?**

Batch processing doesn't support async tools. A batched request with the wait tool or a `status` field on a `tool_result` block ends with an `errored` result instead of a 400 error, so send it outside a batch.